`contact_center:write:queue:admin` and `contact_center:read:queue:admin` each cover three Zoom Contact Center endpoints in the granular OAuth scopes reference of the Zoom plugin for Claude. The write scope applies to creating a queue, batch creating queues with a template and scheduling a callback on a queue. The read scope applies to getting a queue, listing queue templates and listing a queue's scheduled callbacks availability. Listing queues is mapped separately, to `contact_center:read:list_queues:admin`.